**Dialing a number from the host page through Zoom Smart Embed: what message do I send?**

Send a `zp-make-call` message to the embedded phone iframe. In the Smart Embed postMessage Bridge Pattern, an example from the partner-built Zoom plugin in the anthropics/knowledge-work-plugins repository, the `data` object has three fields: `number`, `callerId` and `autoDial`. The first two come from the function's arguments, and `autoDial` is set to `true`:

```javascript
const ZOOM_ORIGIN = 'https://applications.zoom.us';
const iframe = document.querySelector('#zoom-embeddable-phone-iframe');

function makeCall(number, callerId) {
  iframe?.contentWindow?.postMessage({
    type: 'zp-make-call',
    data: { number, callerId, autoDial: true },
  }, ZOOM_ORIGIN);
}
```

As with other Zoom Phone Smart Embed API calls, the example's advice is to make this one only after the iframe readiness callback.